A platform engineer at an online furniture retailer has pulled the usage and cost reports for the company's Claude API spend. The finance lead wants to know, in money, what each proposed change to the product Q&A assistant could save.

This is the case where dollars are justified. With usage and cost reports available, each cost lever's savings ceiling, the most that a change such as prompt caching or batch processing could save, is quoted as a dollar range and labeled `measured`.

The label matters because an estimate and a measurement must not look the same in the report. It tells the finance lead that the range rests on the reports. Had the engineer held only app-side `usage` logs or a bill total, the claim would be a percentage of the current bill. A code read alone would yield relative buckets such as "largest / medium / small".